**Answering custom tool calls when a server tool call is still pending**

*The Claude Messages API gave me `stop_reason: "tool_use"`. The response has calls to my tools and also a `server_tool_use` block without a result. Does that change how I reply? Can my slow tool still go async?*

Reply the normal way: one `user` message that answers the response's `tool_use` blocks. This holds for an unfinished `mcp_tool_use` block too. A slow tool's first result can be a running result, meaning `status: "running"`. Late results, which deliver outcomes of earlier async calls, can share the message. Here `toolu_02` is a new call and `toolu_01` is an earlier one:

```json
{
  "role": "user",
  "content": [
    { "type": "tool_result", "tool_use_id": "toolu_02", "status": "running", "content": "Build started" },
    { "type": "tool_result", "tool_use_id": "toolu_01", "content": "Job 12: 228 passed" }
  ]
}
```